A tool call in Claude Code has a moment before it and a moment after it, and the Cortex AppSec (Palo Alto Networks) plugin includes a component for each. According to the plugin's listing in the Claude plugin marketplace, the one that runs ahead of the call is named PreToolUse, while the one that runs once the call is over is named PostToolUse.